One row of the wages tab in a dental practice's month-end spreadsheet is flagged, and the office manager wants to understand how the difference was worked out.

That tab is the Payroll sheet, which the month-end-prep skill in Anthropic's small-business plugin includes in its close packet workbook only when a payroll connector is connected. The Ledger payroll expense column holds the month's payroll expense lines from the ledger, matched by date. The Delta column is the ledger amount minus the sum of net pay and employer taxes, and it is flagged when it is above 0.50.

Suppose a run has net pay of 6,000.00 and employer taxes of 500.00, which add up to 6,500.00. A ledger expense of 6,512.00 gives a Delta of 12.00, which is flagged. A ledger expense of 6,500.30 gives 0.30, which is not.